The Claude Agent SDK, like Claude Code, recovers automatically from one error raised in a `limited` cloud sandbox of Claude Managed Agents (beta). That error is the 400 returned when a Messages API request attempts to redeem a fallback credit, with a message that includes `cannot be redeemed from a sandbox with restricted network access; retry without it`. Both tools respond by retrying the request without the credit, so the developer does not write that retry.